**`-base-url`: one address, two users**

The `-base-url` value given to `cma-server-admin bootstrap` serves both the workers and the admin CLI of a self-hosted Claude Managed Agents server. Workers reach the server at that address, and the CLI calls the server there too, so the command has to run on a machine that can reach it. The accepted choices follow the workers' location:

* On the machine that runs the quickstart stack: `http://127.0.0.1:8400`
* On another machine: the `https` address of the TLS proxy in front of the server